Twenty-five product teams at Hyun-woo's company each keep a plugin collection, and his nightly build job tries to check them all at once, some as zip uploads and some as public GitHub repositories. He assumed that mixing the two methods would double his allowance.

It does not. In the Plugins API, Validate Plugin Marketplace Archive (`POST /v1/organizations/plugin_marketplaces/validate_archive`) and Validate Plugin Marketplace Repository share one rate limit: 10 requests per minute per organization. Six archive checks plus four repository checks use up a minute, so his 25 checks cannot all go out in one. Each validation request also counts toward the 300 requests per minute that Plugins API `GET` requests share.

The Plugins API is open to Claude Enterprise organizations only, and not to Claude Platform (Claude Console) organizations or organizations with HIPAA readiness enabled.